**Q: I'm new to the claude-for-legal litigation plugin. When it drafts a demand letter, how does it decide how hard the letter should hit, and whose name goes at the bottom?**

It asks. The `demand-draft` skill in Anthropic's litigation-legal plugin puts posture questions to the user before drafting. On tone, the choices are measured, assertive or aggressive, and the answer depends on the relationship, the amount and whether litigation is likely. On signer, the options are the user, the client, the GC (general counsel), or instructed solicitor/counsel. The skill's instruction to Claude is "Don't assume." If the matter file holds prior demand correspondence, Claude is told to read it, because that correspondence establishes the register.